An experiment that gives a single run a different tool list does not call for a second agent in Claude Managed Agents. Model, system prompt and tools are stored on the agent as `model`, `system` and `tools`, but a session may override them when it is created. The change applies to that one session alone. In the Python SDK, the way to request it is to pass `agent` to `client.beta.sessions.create` in its `agent_with_overrides` form, building on an agent that already exists.